**How to wire the Field monitor agent to Notion in Claude Managed Agents**

The last instruction of the Field monitor template for Claude Managed Agents tells the agent to write a dated digest page to Notion, under the team's field-watch database. Before that it takes a topic and a lookback window, 7 days by default, and searches arXiv, Hacker News, lobste.rs and high-signal blogs for matching posts. The Notion connection is declared in the YAML frontmatter of the agent definition, `agent.md`, in two steps.

**Step 1: declare the server.** Add an entry under `mcp_servers`, the list of MCP servers that the agent connects to. Give it a name, the type `url`, and Notion's address.

```yaml
mcp_servers:
  - name: notion
    type: url
    url: https://mcp.notion.com/mcp
```

**Step 2: list the toolsets.** The template's `tools` list has two entries. One is `agent_toolset_20260401`. The other is an `mcp_toolset`, which points to the server by name.

```yaml
tools:
  - type: agent_toolset_20260401
  - type: mcp_toolset
    mcp_server_name: notion
```

The value of `mcp_server_name` is `notion`, the same string as the `name` in step 1. The URL appears only once, in the server entry, and the toolset entry does not repeat it.

**Step 3: look at the deployment file.** The template's scheduled deployment, `deployment-weekly-field-digest.yaml`, includes this line:

```yaml
vault_ids: []
```

As shipped, the list of vault IDs is empty, even though the agent it references declares the Notion server. Neither the server entry nor the toolset entry in the template contains a credential.